Finding acquisition targets by sector and revenue range, drafting a memo for an investment committee, producing a checklist for an acquisition, and building a quarterly dashboard for a fund's companies are four requests shown as sample prompts on claude.com. The samples use healthcare IT companies with $20-50M revenue, a Series C investment in Acme Corp, a mid-market manufacturing acquisition, and Fund III companies. Labeled Deal Sourcing, IC Memo, Due Diligence, and Portfolio Monitoring, they illustrate the Private Equity plugin for Claude.